Part four of the five-part Enterprise Frontier Safeguards (EFS) setup is **Policy for new workspaces**, and an organization can skip it. EFS is in beta on Claude Platform and is configured in the Claude Console. The policy is organization-wide: you select the settings once, and new workspaces then use those EFS controls. It applies only to new workspaces, so existing ones are left as they are.